`GET /v1/compliance/apps/sessions/local` is the "List local sessions" endpoint of the Claude Compliance API. It returns local sessions, which are sessions that ran in products such as Cowork or Claude Code, across all the organizations that the API key may read. Every request must carry the `anthropic-version` header, while the `x-api-key` header is optional. This curl request authenticates with a bearer token:

```bash
curl https://api.anthropic.com/v1/compliance/apps/sessions/local \
    -H 'anthropic-version: 2026-10-21' \
    -H "Authorization: Bearer $ANTHROPIC_COMPLIANCE_API_KEY"
```